**Finding out which settings each request used**

Engineering manager Rosa wants to know how her developers configure Claude Code in practice. A survey gave vague answers about which model and how much reasoning effort people pick.

Claude Code tracing (beta) records these on each `claude_code.llm_request` span, the record of one API request:

- `model` is the model identifier, repeated as `gen_ai.request.model`.
- `speed` is `fast` or `normal`.
- `llm_request.context` is `interaction`, `tool`, or `standalone`, depending on the parent span.
- `effort` is the effort level applied to the request: `low`, `medium`, `high`, `xhigh`, or `max`.

The `effort` attribute requires Claude Code v2.1.274 or later. It is absent when Claude Code sends no effort level, for example on a model that doesn't support effort. Rosa's report therefore keeps a separate bucket for spans without the attribute.